**Per token, per task, per session: three units of Claude Platform cost**

A cost figure on Claude Platform means little until its unit is known, and three units come up repeatedly.

The first is the token. Claude models are priced per token, and the Pricing page (platform.claude.com/docs/en/about-claude/pricing) lists the current rates for every Claude model. An estimate should take its rates from that page. Prompt caching needs particular care here, because the price of a cache read differs by model and no single figure holds for all of them.

The second is the task. A token rate does not say how much a finished piece of work costs, so Anthropic advises comparing models on cost per completed task, not per token. Its cookbook on cost optimization for the Claude API uses the same kind of measure: as each cost lever is applied to a working agent, the notebook shows cost per task after that step.

The third is the session. In Claude Managed Agents, a session budget answers the need to bound how much one session can cost. The cap is hard, it is set on money spent, and it applies to the session. The feature is documented at platform.claude.com/docs/en/managed-agents/budgets. Although the limit is a dollar limit, its amount is written in cents, so "500" means $5.

The three units answer different questions. Per-token rates are the input to a calculation. Cost per task is a measurement that shows whether a change helped. A session budget is neither an input nor a measurement: it is a ceiling that the developer sets on a Claude Managed Agents session.